Browsing a catalog and submitting a transaction are all that end customers do in two of Claude Platform's example offerings. The catalog browser reads descriptions written from the developer's product data. The person submitting a transaction receives one category out of a list that the developer supplies. Claude Platform, which classifies an offering as promptable or non-promptable by its end customers' abilities, gives fixed output as the reason in each case. These two products, product descriptions and expense categorization, are therefore non-promptable.